**Q: If sec-default holds an ask in a headless `-p` run and nobody is there to answer, the call gets refused, right?**

Right, once it reaches that point. An ask that Claude Code's sec-default mod holds over a person's plugin holds whoever answers it: a terminal's dialog, the IDE pane, the desktop app's card, a host, or nobody. It goes on as it would with no plugin loaded, first to auto mode's classifier and then to whoever answers. With nobody to answer, a plain `-p` run refuses it, as do `dontAsk` and a loop no prompt can show in. A teammate under a headless leader waits on its leader instead, which is the engine's own wait.